Ingrid, a site reliability engineer, runs a telemetry collector whose certificate comes from her company's private certificate authority (CA). She set the standard OpenTelemetry certificate variables on each laptop, yet Claude Code's exports don't pick them up.

When the collector is set in the Enterprise Admin Console through **OTLP endpoint** and the developer is signed in, Claude Code's exports to it don't use `OTEL_EXPORTER_OTLP_CERTIFICATE`, `OTEL_EXPORTER_OTLP_CLIENT_CERTIFICATE`, or `OTEL_EXPORTER_OTLP_CLIENT_KEY`. Switching protocols doesn't help, because this holds even over gRPC.

Ingrid needs different variables:

- For a private CA, she uses `NODE_EXTRA_CA_CERTS`.
- For a client certificate, she uses `CLAUDE_CODE_CLIENT_CERT` and `CLAUDE_CODE_CLIENT_KEY`.